**Q: First time doing this. What do I actually click in the Claude Console to publish my Linked billing app?**

For a Linked billing app (Claude Platform OAuth, beta):

1. Save pending edits on the app's tabs, since the Console blocks publishing until you do. Click **Submit for review** on the app's page.
2. If the dialog shows **Prove your domain**, add its TXT record to your DNS, click **Check**, and click **Continue** once the domain reads **Proven**.
3. If **Include your connectors** appears, decide whether to include any.
4. If there's a terms checkbox, select it. The dialog says Linked Billing Terms, meaning the Linked Billing Beta Terms.
5. Click **Submit for review** again to finish.